Application notices, meaning text such as reminders that the application itself produces, have their own place in a Messages API tool loop on Claude Sonnet 5.5 and Claude Haiku 5.5. They go in a `role: "system"` message that follows the `user` message holding the tool results and the user's words. A notice must never share a block with what the user typed.

```json
[
  {
    "role": "user",
    "content": [
      { "type": "tool_result", "tool_use_id": "toolu_01", "content": "12 passed, 0 failed" },
      { "type": "text", "text": "Also update the changelog before you finish." }
    ]
  },
  { "role": "system", "content": "The remaining token budget is now 20,000 tokens." }
]
```